**`'inline'` placement for a Claude Code mod's `Pane`**

`'inline'` is the value of `e.props.placement` in a `ui.render` hook when a Claude Code mod's `Pane` render site sits above the prompt. In this placement the pane grows with the element tree until it reaches a limit, and `bodyRows` reports that limit. To request another limit, use the `rows` field of `$.ui.open`. A tree taller than the pane scrolls as a whole.